**Marking turning points in bold**

A metric whose trend shifts notably, such as growth that turns positive or a margin that expands or compresses, is set in bold type. This instruction comes from the formatting notes for the equity research template of the tear-sheet skill, part of the partner-built S&P Global plugin in the anthropics/financial-services repository.